**Q: I assumed a reply from the Claude API was just the answer text. Why am I seeing several pieces in it?**

A Claude API reply comes in pieces called blocks, and it can include more than the answer that people read. Two kinds of block are common:

- **Thinking blocks** contain Claude's thinking before the answer.
- **Text blocks** contain the answer itself.

With Claude Opus 5.6, thinking blocks look empty by default, but they still contain the full thinking in encrypted form. The two kinds get handled differently on screen and identically in storage: to show people only the answer, pick out the text blocks, and when you save the reply to your conversation history, keep every block exactly as Claude sent it.